# Worked Example: Five Inputs to the Anthropic TypeScript SDK's Partial JSON Parser

The Anthropic SDK for TypeScript (`@anthropic-ai/sdk`) includes a vendored partial JSON parser whose file `parser.ts` has local changes. The five inputs below show how those changes treat cut-off and malformed text.

```text
A: [1, nul
B: [1, banana
C: [1, \
D: [1, 2}
E: [12 3]
```

**Input A** ends partway through the literal `null`. A literal cut off by the end of the text, such as `nul`, is recognized with `LITERALS` and `isTruncatedLiteral`, and the parser drops it.

**Input B** also ends in a bare word, but `banana` is not a cut-off literal. Any unknown word other than a truncated literal is rejected. An unknown word outside a string means that the text is not truncated JSON, so it is not repaired.

**Input C** has a backslash outside a string. The rule about unknown characters outside strings includes the backslash, so no repair is made here either.

**Input D** opens with `[` and closes with `}`. That closing bracket does not match the innermost open one, which is the other condition that marks text as something other than truncated JSON. The parser leaves it unrepaired.

**Input E** has matching brackets and no unknown words, but it places two scalars, the single values `12` and `3`, next to each other without a comma. The function `generate` keeps adjacent scalars apart rather than running them together, so `[12 3]` still fails `JSON.parse`.